The `agent_toolset_20260401` entry, placed in the `tools` array of a Claude Managed Agents agent (beta header `managed-agents-2026-04-01`), is configured in two layers. The first layer, `default_config`, is a single object holding defaults for the whole toolset. The second layer, `configs`, is an array of exceptions in which every element names one tool.

```json
{
  "type": "agent_toolset_20260401",
  "default_config": { "enabled": true },
  "configs": [
    { "name": "web_fetch", "enabled": false },
    { "name": "web_search", "enabled": false }
  ]
}
```

Here the default enables the toolset, and two exceptions turn off the web tools.